Security scanners that flood teams with false positives, yet overlook context-dependent vulnerabilities, are one difficulty facing development teams. Another is quality assurance that is split across multiple specialized tools for different languages and frameworks. Anthropic's customer case study names both as part of the challenge of maintaining code quality at scale, and presents them as the problems that CodeRabbit, with its Claude-powered code review, sets out to address.